Existing plugin controls in Claude Code also cover the small TypeScript functions that users add to change Claude Code's behavior. Those functions are called mods, and the reason the controls reach them is packaging: Anthropic states that mods ship inside plugins, so the controls already in place for plugins apply.